**Q: If I define a custom tool for a Claude Managed Agents agent, where does the tool's code actually run?**

On your own server. Anthropic's Research Desk workshop (anthropics/cwc-workshops) teaches that a custom tool is a name plus a JSON schema, and that the developer's server does the work.

The workshop splits this over two stubs. `TODO(workshop-4)`, in `src/lib/provision.ts`, defines the head-of-research agent's `dispatch_analysts` tool, with no implementation at that point. `TODO(workshop-7)`, in `src/lib/orchestrator.ts`, handles the call: the server answers the `agent.custom_tool_use` event with a `user.custom_tool_result` event. That answer is needed because of the `requires_action` state, in which the platform waits on your server.